**Breaking down usage and cost from Go**

Filtering or grouping usage and cost reports by parent organization became available in anthropic-sdk-go on 2026-11-09, in release 2.8.0. Reports by dimension had arrived earlier, on 2026-10-23, and code that still calls the older reports should account for their having been marked legacy on that date. The Anthropic Go SDK release responsible was 2.2.0, which also introduced support for message threads.